**Q: I'm new to MCP. My issue-tracker server has four operations. One big tool or several?**

Use several. For an action space under about 15 operations, the `build-mcp-server` skill (mcp-server-dev plugin) recommends Pattern A: one dedicated tool per action, each with a tight description and schema. Its example:

```
create_issue    — Create a new issue. Params: title, body, labels[]
update_issue    — Update an existing issue. Params: id, title?, body?, state?
search_issues   — Search issues by query string. Params: query, limit?
add_comment     — Add a comment to an issue. Params: issue_id, body
```

The skill's reasoning is that Claude reads the tool list once and knows what's possible without discovery round-trips, and each schema validates inputs precisely. It says the pattern is especially good for MCP apps, which are servers with interactive in-chat widgets, because each widget binds naturally to one tool.